**Slack Connect channels in Claude Tag**

A Slack Connect channel is a Slack channel shared with another company. Once Claude is turned on in such a channel, the Claude Tag bundles attached directly to it apply there. This includes bundles an admin attached earlier, before the channel was shared. The access isn't limited to the organization's own staff: Claude can use those bundles' connectors for the other company's people in the channel as well.